Lena, a designer at a consultancy on a Claude Team plan, had Claude Code lay out three homepage options side by side on a web page. Her client has no Claude account, so she has been emailing screenshots instead of a link.

The page is an artifact, a live, interactive page that Claude Code publishes to claude.ai, and what Lena needs is public sharing: a link that anyone can view without signing in. Public sharing is off by default on Team and Enterprise plans. An Owner allows it by going to **Organization settings > Artifacts** in claude.ai and turning on **External sharing** under the **Artifacts** toggle. Members can then publish artifacts to public links. There is one exception: if the organization uses customer-managed encryption keys (CMEK), its members can't share artifacts publicly.